# Questions and answers: temporary reminders in Claude tool loops

**Why not insert a reminder for one request and remove it afterward?**

Removal rewrites the conversation history. Prompt caching on the Claude API depends on an exact prefix match, so the cache misses from the position where the reminder used to be.

**Is a cache miss the only consequence?**

On several models there is a second one: all thinking blocks after the edit are invalidated. This holds for Claude Opus 5.5 and 5.6, Claude Sonnet 5.5 and 5.6, Claude Haiku 5.5, Claude Fable 5.1 and 5.2, and Claude Mythos 5.1 and 5.2.

**How can a reminder apply to one turn without being deleted?**

Send it as a mid-conversation system message, meaning a `role: "system"` entry inside `messages`, and add the `clear_at` field:

```json
{"role": "system", "content": "Cite the file path for each finding.", "clear_at": "next_user_message"}
```

**Does that need a beta?**

The `clear_at` field requires `mid-conversation-system-clear-at-2026-08-21`, whereas plain mid-conversation system messages need no beta header. The two share the same models and platforms, so Claude Sonnet 5, which lacks mid-conversation system messages, lacks `clear_at` too.

**What is the alternative without the beta?**

Write the reminder as a `text` block following the `tool_result` blocks within the same user message. In both forms, each tool result gets a new copy and the old copies remain.

**Should every model get a reminder after every tool result?**

Claude Sonnet 5.5 should not. It can ignore reminders sent that way, whether they arrive as `clear_at` system messages or as trailing `text` blocks.